An administrator launches Claude Code from a wrapper script that hands it a configuration file by path. A variable mix-up points the script at a large data export, and `claude` quits at startup with exit code 1:

```text
Error: Settings file exceeds the 2MiB limit: /path/to/settings.json
```

The limit belongs to Claude Code's `--settings` flag. A file larger than 2 MiB isn't loaded, and the message ends with the offending path, which shows him what the script really passed. The fix is to point `--settings` at a regular JSON settings file under 2 MiB. Before v2.1.214, Claude Code read the file with no size check, so a multi-gigabyte file or a device file such as `/dev/zero` grew memory without bound.